**What REVIEW.md can contain**

REVIEW.md, placed in the repository root, gives review-specific rules to Code Review for Claude Code, the GitHub pull request reviewer on Team and Enterprise plans. It can encode four kinds of guidance: company or team style guidelines; language- or framework-specific conventions not covered by linters; things Claude should always flag, such as "any new API route must have an integration test"; and things Claude should skip, such as "don't comment on generated code."